A reliability engineer reuses a Cowork usage dashboard from a previous employer, and every column for email address and account comes up blank. His new company runs Cowork as a third-party deployment.

The blanks are expected behavior of Cowork's OpenTelemetry monitoring. The account attributes `organization.id`, `user.account_uuid`, `user.account_id` and `user.email` appear on first-party deployments only. On third-party deployments the export carries the signed-in user's identity as the `enduser.id` resource attribute instead, so he points the dashboard's user column at `enduser.id`.

He can also read `process.owner`, a resource attribute that holds the operating-system login name. It is standard OpenTelemetry process metadata and is present on all deployments, first-party and third-party. Monitoring of sessions on a user's computer requires Claude desktop app version 1.1.4173 or later.